**Q: My iOS simulator stopped while Claude Code Desktop stayed open over lunch. Is there an idle timeout?**

A: Yes, on Claude Desktop v19.9903.0 or later. A simulator the app booted shuts down after about 60 minutes without use, once Claude is idle in every local session. A pane showing the device on screen counts as use. If attached devices reach one per 8 GB of your Mac's memory, any but the most recently used can shut down after about 10 minutes unused; one with some iOS services off counts as half. Devices stay running if Device Hub or Apple's Simulator app is running.

The iOS Simulator pane is a macOS public beta (Pro, Max, Ultra, Team, Enterprise), unavailable with third-party providers or an Enterprise HIPAA configuration.